The work-item `secret`, exposed as the environment variable `ANTHROPIC_WORK_SECRET`, is a per-session credential in Claude Managed Agents self-hosted sandboxes. A work item is the unit that a worker claims from the environment's queue, and Anthropic issues the secret on that claimed item. You never generate it yourself. It authorizes posting that session's events, and it authorizes reading and writing the memory stores attached to that session.